**Worked example: reading the "Daily order report" deployment**

A deployment in the Claude Managed Agents beta ties an agent to an environment, credentials, initial events and an optional schedule so that the agent can run autonomously. Here is part of a sample response from the Claude API's Get Deployment endpoint:

```json
{
  "agent": {"id": "agent_011CZkYpogX7uDKUyvBTophP", "type": "agent", "version": 1},
  "environment_id": "env_011CZkZ9X2dpNyB7HsEFoRfW",
  "vault_ids": ["vlt_011CZkZDLs7fYzm1hXNPeRjv"],
  "initial_events": [
    {
      "content": [{"text": "Compile yesterday's orders into report.md.", "type": "text"}],
      "type": "user.message"
    }
  ],
  "schedule": {
    "expression": "0 9 * * 1-5",
    "timezone": "America/Los_Angeles",
    "type": "cron",
    "last_run_at": "2026-03-16T16:00:09Z",
    "upcoming_runs_at": ["2026-03-17T16:00:00Z", "2026-03-18T16:00:00Z"]
  },
  "budget": {"max_list_cost": {"amount": "2500", "currency": "USD"}, "type": "limit"}
}
```

**Which agent?** The `agent` object gives an ID beginning `agent_`, the type `"agent"` and version 1.

**With which environment and vaults?** The environment is one ID beginning `env_`. Vaults arrive as an array, here holding a single ID beginning `vlt_`.

**What is the agent told?** The one entry in `initial_events` is a `user.message` event whose `content` array holds a text block asking for yesterday's orders to be compiled into report.md.

**When does it run?** The schedule has type `"cron"`. Its expression, `0 9 * * 1-5`, means 9:00 on weekdays, and the time zone is `America/Los_Angeles`. The most recent run is recorded in `last_run_at`, and `upcoming_runs_at` lists two timestamps still to come.

**What is the budget?** The budget has type `"limit"`, with a `max_list_cost` in USD. Its `amount` is a string counted in cents, so `"2500"` is $25, not $2,500.